Graham teaches a two-week programming workshop and wants Claude Code to stay on the version his handouts describe. He would like to upgrade on his own schedule, after the course ends.

Setting `DISABLE_AUTOUPDATER` to `1` fits that plan. It disables Claude Code's automatic background updates, while the manual `claude update` command still works. Placed under the `env` key in `~/.claude/settings.json`, it applies every time `claude` runs:

```json
{
  "env": {
    "DISABLE_AUTOUPDATER": "1"
  }
}
```

On the last day, Graham runs `claude update` himself. The classroom machines need more thought, because a curious student could run that same command midweek and `DISABLE_AUTOUPDATER` would not stop it. To block both the background updates and the manual command, he uses `DISABLE_UPDATES` on those machines instead.